**`GET /v1/user_profiles/{id}`: what its `400` and `404` mean**

`GET /v1/user_profiles/{id}` is the status check that an app's back end calls to learn whether a customer is linked under Linked billing, part of Claude Platform OAuth (a Beta Service, so behavior can change). It answers `400` in two situations: the `oauth_app_id` value isn't in the form of a client ID, or the request has no beta header. It answers `404` when the user profile named in the path, a `uprof_…` ID, doesn't exist.